**What outcomes can a single request inside a Claude Message Batch end up with? I want my code to cover every case.**

There are four. In the Claude API's Message Batches, the processing result for a request is a `MessageBatchResult`, and its definition names four alternatives:

```
MessageBatchResult = MessageBatchSucceededResult or MessageBatchErroredResult or MessageBatchCanceledResult or MessageBatchExpiredResult
```

As the names indicate, these correspond to succeeded, errored, canceled and expired requests. The result describes an individual request in the batch, so code that handles `MessageBatchSucceededResult`, `MessageBatchErroredResult`, `MessageBatchCanceledResult` and `MessageBatchExpiredResult` covers each type that a `MessageBatchResult` can be.